To show a filename beside each attachment, a wedding-planning app loops through every document it has uploaded to Claude until it finds the matching ID. The developer suspects that scanning the whole collection for one entry is unnecessary.

It is. The Files API has a lookup for a single file: in the TypeScript SDK, `client.files.retrieveMetadata()` takes the file ID as a string and returns that file's metadata.

```typescript
import Anthropic from "@anthropic-ai/sdk";

const client = new Anthropic();

const meta = await client.files.retrieveMetadata("file_011CNha8iCJcU1wXNR6q4V8w");
console.log(meta.filename, meta.size_bytes);
```

The app can display `meta.filename` as the label and `meta.size_bytes` as the size, dropping the loop entirely. Because the Files API is out of beta, no beta header is sent, but `@anthropic-ai/sdk` must be version 0.119.0 or later. This works on the Claude API and is not available on Amazon Bedrock or Google Vertex AI.